**How to audit an agent harness for hidden history edits on Claude Fable 5.1**

A harness is the code that assembles each Claude API request in an agent loop. With Claude Fable 5.1 it should only ever add to the history: each assistant turn goes back exactly as returned, thinking blocks included, and earlier turns stay untouched. The reason is the prefix check, which accepts a thinking block only if the system prompt, the tool list and all messages before that block are unchanged. A failed check might or might not produce a 400 error, so an error-free run doesn't prove the harness is clean. Two tests can settle it.

**Test 1: let the API report.** Send the beta header `thinking-binding-controls-2026-08-01` and set `thinking.block_binding.prefix_mismatch_behavior` to `"drop_block"`. The API then drops invalid blocks. (The other value, `"error"`, rejects the request with a 400.) Run a session this way and log `input_transformations` to find the edits.

**Test 2: compare the requests yourself.** Capture the exact request bodies over a few normal turns. Each one should match its predecessor up to the appended turns. This plain Python check works on bodies saved as dictionaries:

```python
def find_edits(requests):
    for i, (old, new) in enumerate(zip(requests, requests[1:]), start=1):
        if old.get("system") != new.get("system"):
            print(f"request {i}: system changed")
        if old.get("tools") != new.get("tools"):
            print(f"request {i}: tools changed")
        n = len(old["messages"])
        if new["messages"][:n] != old["messages"]:
            print(f"request {i}: earlier messages changed")
```

**What to look for.** Three edits are known to fail the check: reminders that are injected for one turn and then removed, older turns summarized in place, and a system prompt that changes mid-session. Each also invalidates the prompt cache from the changed point onward.